The session file listing in Claude Managed Agents (beta), requested in the Anthropic Go SDK through `client.Beta.Files.ListAutoPaging` with `ScopeID` set to the session ID, can lag behind the session. Once the session goes idle, its output files may need a few seconds before they are listed. If an expected file is absent, the code should request the listing again.

```go
files := client.Beta.Files.ListAutoPaging(ctx, anthropic.BetaFileListParams{
    ScopeID: anthropic.String(session.ID),
    Betas:   []anthropic.AnthropicBeta{anthropic.AnthropicBetaManagedAgents2026_04_01},
})
```